Fatima, a data scientist, opens Claude Code the morning after her team's notebook-cleanup plugin was given a new name by its maintainer. She sees a message of this form:

```
Plugin "<name>" not cached at <path>
```

She starts looking for folders to delete so that she can set everything up from scratch.

The remedy for this message on a renamed plugin is a single command, run inside a Claude Code session:

```
/reload-plugins
```

The rename came from the `renames` map in the marketplace's `marketplace.json`, which maps a plugin's former name to its current one so that Claude Code can migrate existing users. Maintainers who rename a plugin this way should tell anyone who reports the "not cached" message to run `/reload-plugins` in a session, as Fatima now does.